An SDK contributor named Farah needs a data type for recording which optional add-ons a Model Context Protocol (MCP) peer supports. Her first draft is a plain list of names, but some add-ons also carry configuration, and a list has nowhere to hold it.

SEP-2133, the MCP extensions proposal created 2025-01-21, defines the shape as a map. It adds an `extensions` field to both client and server capabilities. Each key is an extension identifier in the form `{vendor-prefix}/{extension-name}`, and each value is a settings object for that extension:

```json
"extensions": {
  "io.modelcontextprotocol/ui": {
    "mimeTypes": ["text/html;profile=mcp-app"]
  }
}
```

Every extension specifies the schema of its own settings object, so Farah cannot assume one fixed set of fields. An empty object, `{}`, indicates no settings. SEP-2133 records the design as accepted; the current MCP specification governs any later changes.